Someone who wonders whether Claude or another AI can be trusted with data analysis can find out by testing it on a dataset whose answers they worked out earlier by hand. Each check reveals something about the AI's capabilities, and that knowledge may shift which work gets handed to it in the future. This cycle of evaluating and then adjusting the handoff is called the delegation diligence loop. It appears in the Claude 101 course on Claude Academy, in a video taken from the AI Fluency for nonprofits course.